An engineer at a podcast production studio records interviews over Zoom and wants the sound sent to a speech-to-text service during the call. The service asks for a sample rate, channel count and encoding, and he doesn't know what to enter.

The Zoom plugin for Claude, in Anthropic's knowledge-work-plugins repository, answers this in its audio example for Zoom RTMS (Realtime Media Streams). The audio there is PCM 16-bit, 16kHz, mono. It arrives as base64 in `message.data`, so the code decodes it into a buffer first and then passes it along with matching settings.

```javascript
function processAudio(message) {
  const audioBuffer = Buffer.from(message.data, 'base64');
  transcriptionService.processChunk(audioBuffer, {
    sampleRate: 16000,
    channels: 1,
    format: 'pcm_s16le'
  });
}
```

The values he needs are `16000`, `1` and `'pcm_s16le'`. The example names OpenAI Whisper and Deepgram as possible transcription services.